When a request to change an organization's Compliance Settings fails, the place to look for a specific cause is `error.details.error_code` in the response body. A 403 response can carry `sandbox_egress_restricted` there, and a 400 response can carry `compliance_api_in_use`. General HTTP errors remain possible in addition to these two. Both codes are listed for the Claude API's beta Update Compliance Settings endpoint, `POST /v1/organizations/compliance_settings`.